# launch-your-agent: a guided build on Claude Managed Agents

Anthropic's GitHub repository `anthropics/launch-your-agent` holds a Claude Code skill of the same name. Its audience is the technical founder, and its job is to help that person build whatever they want on Claude Managed Agents, abbreviated CMA. The README gives three examples of what might be built: an internal worker, a piece of the founder's product, or a customer-facing agent.

The skill begins with an interview about what the founder wants to build. From the answers it scopes a v0, the first version, and launches that version in the founder's own account. Grading comes next, and the standard is the founder's own definition of done. The skill then iterates. An agent that should run on a clock is put on a scheduled deployment, and everything bigger than the v0 is laid out as an explicit v1/v2 plan.

This sequence is organized into 4 phases in the main skill, which lives in `.claude/skills/launch-your-agent/`:

1. interview
2. stage & launch
3. grade & iterate
4. run without you

Alongside the phases, the skill directory carries four references: an interview mapping, verified API call shapes, an examples bank and an overview template.

The README calls launch-your-agent an educational skill. It walks the user through composing managed-agent primitives, the building blocks of CMA, to solve that user's problem. Teaching has a cost here: because the skill explains each step, it is more token-intensive than a purpose-built agent would be.